**Can a Bedrock agent search the web or fetch a page with built-in tools?**

No. Claude Managed Agents on Amazon Bedrock (beta) provides neither the web search tool nor the web fetch tool in its agent toolset. There is no need to disable them, and trying to do so backfires: a 400 error comes back whenever either tool is named in the toolset's `configs` field, whether the entry enables or disables it. When reusing an agent definition written for the Claude API, delete those two entries from `configs` (C# and Go: `Configs`) before sending it.